If a user asks for an item that isn't sold, they receive a plain answer together with the closest products that are sold. The reason given is that only products and designs which can actually be made are ever offered. This behaviour is stated in the Claude marketplace listing for Merch Maker, the plugin that designs custom merch with users in the chat.